Pointing a Claude Managed Agents (beta) agent at a skill means saying who made it and which one it is, and optionally which version. A pre-built document skill from Anthropic is identified by name (`"docx"`, `"pdf"`, `"pptx"`, `"xlsx"`) and marked `"anthropic"`. Your organization's own skill is identified by a Skills API ID like `"skill_abc123"` and marked `"custom"`. In each entry of the agent's `skills` array, the marker goes in `type`, the name or ID in `skill_id`, and the version, if given, in `version`. In TypeScript:

```ts
skills: [
  { type: "anthropic", skill_id: "docx" },
  { type: "custom", skill_id: "skill_abc123" },
],
```